**"ZlibError fetching" and 413 failures in Claude Code**

Raw "ZlibError fetching" text used to appear when a compressed response was cut or damaged by a proxy or gateway. A separate problem hit long conversations where such an intermediary enforced a request size limit: each message failed with a 413, and so did `/compact`. Version 2.1.332 of Claude Code addressed both, ending the first kind of turn with a plainly worded error and improving recovery from the second.